A PDF, an Excel workbook, or a JPEG image stored in Drive is readable by Claude, because support goes beyond Google's own Docs, Sheets, and Slides. Word and PowerPoint files, PNG images, and OpenDocument text, spreadsheet, and presentation files are readable too. Size is the caveat, since Claude may get only part of the content of a very large file in any format. This reading happens through the Google Drive connector when it is on in the conversation.